Round-the-clock operation without staff burnout is now possible for home care agencies, according to Victor Hunt, who heads Zingage as CEO. Hunt also said, "The people running these agencies can redirect their energy toward growing the business and improving care quality rather than putting out fires." His company, Zingage, builds AI agents on Claude that automate back-office work for home-based care providers.